**`runner.generate_tool_call_response()` (Anthropic Python SDK)**

`generate_tool_call_response()` is a method on the runner returned by the beta `client.beta.messages.tool_runner` in the Anthropic Python SDK. It returns the `tool_result` message that the runner sends next. The runner caches this response and reuses it internally, so peeking at it does not run the tool again. The Claude Cookbook zoom-tool notebook calls it after a message that contains tool calls:

```python
for message in runner:
    called = [block for block in message.content if block.type == "tool_use"]
    if called:
        peek = cast(Any, runner.generate_tool_call_response())
        for tool_result in peek["content"] if peek else []:
            ...
```